**Q: As an engineer, I'd guess Rakuten's agent for production errors still needs the engineering team to install it on each product. Right?**

No, it was distributed so as to remove that dependency. Tanapat Ratana, who led Rakuten's Applied AI Group, designed an agent that investigates production exceptions, delivers root cause analysis to Slack and self-improves from feedback. According to Yusuke Kaji, Rakuten's General Manager of AI for Business, in a Q&A with Anthropic about Claude Managed Agents, Ratana distributed the agent across teams so that non-engineers could set it up on their own products without relying on the engineering team. Kaji named product manager Shoko Sakamoto as one such non-engineer.